The event `plugin_installation_preference_updated` covers both setting and removing a plugin installation setting in a Claude Enterprise organization. An installation setting controls who can use an organization-owned plugin, either across the whole organization or for one group. When the event appears on the Compliance API Activity Feed, it identifies the plugin by `name` and `marketplace_id` rather than by the plugin's `id`.